Before adding anything new to Claude, the volunteer who runs a community makerspace likes to know what a tool contains and which outside address it talks to. Members have asked for something that turns a described circuit into a printable diagram, so he opens the Claude marketplace listing for the Circuit Diagram Maker plugin.

The listing's "What's included" list answers his question with two components. The first is Pagespool for Schemdraw, which connects to api.pagespool.com. The second is circuit-diagram-maker, which is described as for use when someone wants a circuit diagram, a schematic or a wiring diagram drawn. He can tell members that the plugin has these two parts and that api.pagespool.com is the address the listing names. He also passes along the listing's warning that the drawing Claude produces is not tested or checked for safety.